**Q: I've used the TRES plugin for a while. My read is that the ERP sync prompt exists because a sync is tougher to reverse than a match. Is that the reason?**

Yes. The `tres-invoice-bill-matching` skill in the TRES Finance plugin for Claude Code gives the sync its own gate because the call is visible in the ERP and harder to undo than the match itself. Claude is told to ask "Sync this transaction to {erpName} now? (y/n)" every time, and to run the mutation only on an explicit yes:

```graphql
mutation Sync($txIds: [String]!, $entityType: String!) {
  syncSpecificTransactions(transactionIds: $txIds, entitySourceType: $entityType) { status }
}
```

The `entitySourceType` argument mirrors the `entityType` used in the earlier `matchApAr` call that linked the transaction to the invoice or bill.